`teammateMode: "iterm2"` is a setting that Claude Code added in version 2.1.186. It arrived with a warning that is shown when auto mode cannot find the `it2` CLI. Version 2.1.186 also gave `/login` a new option, labelled "Claude Platform on AWS - refresh credentials", which appears when `awsAuthRefresh` is configured.